**Writing up our architecture, and one step is blank: how does Anthropic find the keys for checking JWTs from our Okta server?**

Through discovery. In Claude API Workload Identity Federation, the federation issuer is the resource that registers your Okta custom authorization server with Anthropic, and for Okta it uses discovery mode:

```json
"jwks": { "type": "discovery" }
```

With that setting, Anthropic does a two-step lookup. It reads Okta's `.well-known/openid-configuration` discovery document, finds the `jwks_uri` advertised in it, and fetches the JWKS (the set of signing keys) from that address. Your part is to supply the custom authorization server URL as `issuer_url` and choose discovery mode.